**`anthropic.advisor` in session turn spans**

`anthropic.advisor` is the value of `gen_ai.agent.name` on an `anthropic.session.turn` span when the turn runs on an advisor thread in a Managed Agents session. The Claude API emits this OpenTelemetry span, and on such a thread its `gen_ai.request.model` holds the advisor's model. Four attributes found on other threads' turn spans are absent here: `gen_ai.agent.id`, `gen_ai.agent.description`, `gen_ai.system_instructions` and `gen_ai.input.messages`.